The create-cowork-plugin skill, part of Anthropic's knowledge-work-plugins repository, delivers a finished plugin as a zipped `.plugin` file. Its packaging command zips the plugin directory, excludes `.DS_Store` files and copies the result to the outputs folder:

```bash
cd /path/to/plugin-dir && zip -r /tmp/plugin-name.plugin . -x "*.DS_Store" && cp /tmp/plugin-name.plugin /path/to/outputs/plugin-name.plugin
```

The skill says always to create the zip in `/tmp/` first and then copy it, because writing directly to the outputs folder may fail due to permissions.